**Keep seeing "Covered Models" in the paperwork from our vendor. Meaning?**

Covered Models is Anthropic's term for the models that require data retention. It matters because of the data retention exemption: if Anthropic approves the application your company submits from a software vendor's link, your requests to Covered Models through that vendor can run under the vendor's Legacy zero data retention (Legacy ZDR).

The exemption has limits. Your vendor must have Legacy ZDR and must have finished its own steps with Anthropic, or the exemption doesn't apply. It extends only to your company's internal use. Cyber Verification Program requests are left out of it altogether.